**Forum answer: "What can I keep when I add Linked billing?"**

> *We already create Claude user profiles for our customers and call `claude-sonnet-4-6` and `claude-opus-4-8`. We want customers' own Claude organizations to pay. Do we start over?*

Most of your setup carries over to Linked billing, which is in beta on the Claude API.

**Your profiles.** A user profile lives in your organization and stands for one customer. With Linked billing, a request that bills the customer carries that profile's ID, and the ID tells Anthropic whom to charge. You may link a profile that you already have. Its ID stays the same and its usage history is kept. Archived profiles are the exception: they can't be linked. Check two things first, since each one changes the profile that you create: whether you have a profile for each person, and whether you resell API access.

**Your models.** Both of yours are supported. The full list:

| Family | Model IDs |
| --- | --- |
| Sonnet | `claude-sonnet-5-6`, `claude-sonnet-5-5`, `claude-sonnet-5`, `claude-sonnet-4-6` |
| Opus | `claude-opus-5-6`, `claude-opus-5-5`, `claude-opus-5`, `claude-opus-4-8`, `claude-opus-4-7`, `claude-opus-4-6`, `claude-opus-4-5-20251101` |
| Haiku | `claude-haiku-5-5`, `claude-haiku-4-5-20251001` |
| Fable | `claude-fable-5-2`, `claude-fable-5-1`, `claude-fable-5` |
| Mythos | `claude-mythos-5-2`, `claude-mythos-5-1`, `claude-mythos-5`, `claude-mythos-preview` |

**Your request code.** The feature's beta header is `user-profiles-billing-2026-10-01`. You need it only on requests that send `billing_policy`. Calls that leave out `billing_policy` don't need this header, so there is no reason to add it across your whole codebase.